`CreateMessageResult`, the Model Context Protocol (MCP) type that carries a sampled LLM message from client to server, comes with a human-in-the-loop expectation. Before returning it, the client should inform the user, who can then inspect the response and decide whether the server is allowed to see it. This applies to replies to `sampling/createMessage` in protocol version 2026-07-28, where the type is deprecated (SEP-2577) but still specified.